A bar group gives its menu-writing agent a house cocktail handbook that it should consult but never alter. In the transcript, a file edit is refused, yet a later shell find-and-replace on the same file succeeds. The developer suspects a bug.

This is expected for a memory store attached with `read_only` access in a self-hosted Claude Managed Agents (beta) sandbox. The setting protects the Anthropic-hosted store from upload, not the working copy under `/mnt/memory/` from local modification.

Blocked: the worker's `write` and `edit` tools refuse to write under the store's directory, the worker uploads nothing from it, and the memory store endpoints reject writes made with the session's `secret` credential (`Secret` in C# and Go).

Not blocked: commands run through the `bash` tool, plus custom tools or MCP servers served from the sandbox, which have the worker's permissions.